**Where the ZDR line falls: around the threaded request**

Adopting a feature that lacks zero data retention (ZDR) eligibility raises a question about everything else an organization runs on Claude Platform. For `/v1/messages` requests with the `thread` parameter, the answer has two halves. Other ZDR eligible features remain usable as before, while the requests that include `thread` are themselves not eligible. Those requests make up message threads, the beta capability for sending only new messages on each turn.